A podcast production company has an agent draft show notes and chapter markers. Its producer console works out usage by adding up numbers from individual model calls, and it keeps the spending cap in a separate table. When a job stops at the cap, the producer has to piece the picture together.

Claude Managed Agents reports all of this in one event, `session.usage`, a snapshot of the session's cumulative usage. It carries:

- cumulative token totals
- `list_cost`, the session's tracked list cost
- `active_seconds`, the figure that runtime cost is priced on
- `server_tool_use` counts
- an echo of the session's `budget`, present only when one is set

When a budgeted session pauses at its cap, this event immediately precedes `session.status_idle` with `stop_reason: budget_reached`. The console can show cost and cap side by side from that single payload, and it should allow for `budget` being absent on sessions that have none.